Claude Haiku 5.5, Claude Sonnet 5.5, Claude Opus 5.5, and Claude Fable 5.1 make up one platform's whole list for compaction with preserved thinking, the Messages API beta in which thinking can survive in turns kept after an API-written summary. That four-model list, shorter than the nine models on the Claude API, belongs to Amazon Bedrock.